**Q: So our team keeps its Zoom whiteboards in projects, and I'd like a little app that invites people to a project, shows who's on it, changes them and removes them. What permissions would I be asking for?**

You would be working with the four `project_collaborator` scopes. In the partner-built Zoom plugin from Anthropic's knowledge-work-plugins repository, the granular OAuth scopes reference lists the permission string for each Zoom endpoint. Sharing a project to new users uses `whiteboard:write:project_collaborator`. Getting a project's collaborators uses `whiteboard:read:project_collaborator`. Updating them uses `whiteboard:update:project_collaborator`, and removing a collaborator uses `whiteboard:delete:project_collaborator`. Every one of the four is also listed in an `:admin` version, such as `whiteboard:write:project_collaborator:admin`.